**I'm porting a curl prototype to the Anthropic Python SDK. My script set the MCP beta as an HTTP header. Where does that go now?**

Over raw HTTP, the MCP connector's beta name goes in the `anthropic-beta` header, where it can sit next to betas for other features with commas between the names. The Python SDK takes the same name as an item in the `betas` list of `client.beta.messages.create`:

```python
response = client.beta.messages.create(
    model="claude-opus-5-6",
    max_tokens=1024,
    betas=["mcp-client-2026-09-15"],
    mcp_servers=mcp_servers,
    tools=[{"type": "mcp_toolset", "mcp_server_name": "example-mcp"}],
    messages=messages,
)
```

Here `client` is `anthropic.Anthropic()`, `mcp_servers` defines a server named `example-mcp`, and `messages` is your conversation. Keep just one `mcp-client` name per request, picked from those your platform accepts, since each name selects a different connector version.